**Q: I've been reading how discover-brand triages results. My understanding is that something scoring under 0.5 can still be picked for full retrieval. Is that so?**

Yes. In Tribe AI's Brand Voice plugin for Claude Cowork, the discover-brand skill's triage sends the top 5-15 sources to deep fetch, the stage at which they are fully retrieved and analyzed. A ranked score above 0.5 is one criterion among four:

- a ranked score above 0.5
- all AUTHORITATIVE sources (official brand documentation), regardless of score
- at least one source per category if available, which overrides the score threshold
- at least one source per platform if available

An official guide with a low score therefore still qualifies, and a category can be represented by an item that sits below 0.5.